How do you word a prompt so that a multiday build gets checked along the way? A podcast hosting company faces this question as Claude Fable 5 rebuilds its subscription billing service from a written spec. At present, a developer interrupts every few hours to type "please test what you have."

For long-running Claude Fable 5 tasks, Anthropic recommends putting this instruction in the prompt:

```text
Establish a method for checking your own work at an interval of [X] as you build. Run this every [X interval], verifying your work with subagents against the specification.
```

The developer replaces both placeholders with a cadence that suits the project, for example each completed billing module. The wording delegates the check to subagents because separate verifiers that start from a fresh context tend to outperform self-critique. It also names the specification as the yardstick.